**I'm modeling the Claude API's plugin types in our code. Are a plugin's owner and a plugin actor the same type?**

They are separate types in the organization Plugins resource. Ownership has two: `PluginOwnerType` is a string, either `"organization"` or `"user"`, and `PluginOwner` is a union of `PluginOwnerOrganization` and `PluginOwnerUser`. `PluginActor` is its own union, made of `PluginUserActor` and `PluginAPIActor`.

```
PluginOwnerType = "organization" or "user"
PluginOwner = PluginOwnerOrganization or PluginOwnerUser
PluginActor = PluginUserActor or PluginAPIActor
```

Both unions have a user variant, but the other variant differs: `PluginOwner` has an organization one, while `PluginActor` has an API one. Keep them distinct in your model.